**Cache-creation tokens come as two numbers**

A parser that expects one number for cache-creation input tokens in the Claude API's legacy usage report will find two, named `ephemeral_1h_input_tokens` and `ephemeral_5m_input_tokens`. Tokens read from the cache are a plain number in `cache_read_input_tokens`, whereas the two creation counts are nested in an object:

```json
"cache_creation": {
  "ephemeral_1h_input_tokens": 0,
  "ephemeral_5m_input_tokens": 0
},
"cache_read_input_tokens": 200
```

That object is `cache_creation`, found on each `results` item of Get Messages Usage Report (`GET /v1/organizations/usage_report/messages`). For a new integration, `GET /v1/organizations/analytics/usage` is the recommended endpoint.